**Pulling the answer out of a finished session**

A data engineer has an agent that classifies survey comments and is prompted to answer in one line of JSON. Her session has gone idle, but listing it gives her a series of event objects rather than a string she can parse.

In Claude Managed Agents, the reply is carried by events whose `type` is `agent.message`. Each has `content` blocks, and joining their `text` rebuilds the reply. With the Python SDK:

```python
import json

events = client.beta.sessions.events.list(session.id).data
agent_events = [e for e in events if e.type == "agent.message"]
reply = "".join(b.text for e in agent_events for b in e.content)
verdict = json.loads(reply)

client.beta.sessions.archive(session.id)
```

She should read the events after the last one has the type `session.status_idle`. The final line archives the finished session, and placing that call in a `finally` block makes it run even when parsing fails.